**Troubleshooting: an image request to Claude does not work after a platform or model change**

Code that sends images to Claude can depend on features that differ across platforms. Work through these checks in order.

**Is vision offered on the platform?** The feature has stable status on Microsoft Foundry, Claude Platform on AWS, the Claude API, Amazon Bedrock, Amazon Bedrock (bedrock-runtime), Claude Models on Google Cloud (Anthropic managed) and Claude Models on Google Cloud (Google managed).

**Is the model supported?** Compare the model name with the supported set:

- Fable: `claude-fable-5-2`, `claude-fable-5-1`, `claude-fable-5`
- Mythos: `claude-mythos-5-2`, `claude-mythos-5-1`, `claude-mythos-5`, `claude-mythos-preview`
- Opus: `claude-opus-5-6`, `claude-opus-5-5`, `claude-opus-5`, `claude-opus-4-8`, `claude-opus-4-7`, `claude-opus-4-6`, `claude-opus-4-5-20251101`
- Sonnet: `claude-sonnet-5-6`, `claude-sonnet-5-5`, `claude-sonnet-5`, `claude-sonnet-4-6`
- Haiku: `claude-haiku-5-5`, `claude-haiku-4-5-20251001`

**Does the platform accept the source type?** Each `image` content block has a `source` that locates the picture. A `url` source points to an online image, and a `file` source cites a Files API `file_id`. Neither is available on Amazon Bedrock, on bedrock-runtime, or on the Google managed form of Claude Models on Google Cloud. Rewrite the block to embed the image as base64, where `image1_data` is the encoded string:

```python
{
    "type": "image",
    "source": {"type": "base64", "media_type": "image/png", "data": image1_data},
}
```

**Is an image or the request too large?** On Amazon Bedrock and Amazon Bedrock (bedrock-runtime), one image may be at most 5 MB once base64-encoded, so measure the encoded data. The total request size is lower there too. On Claude Models on Google Cloud (Google managed), the request size limit is smaller than the Claude API's, which means a request that fits on the Claude API may not fit there.